After reading his growth brief, a gym owner asks Claude to send one promotional email to his members tonight and to hand him the full subscriber list. Anthropic's Small Business plugin sets limits on both requests, because Mailchimp is read-and-draft only in this plugin.

Mailchimp has no send path here, so the email can't go out through the plugin's Mailchimp connection. Its campaign planner will also refuse a single-campaign request, since it produces multi-channel plans only. As for the subscriber list, the plugin's growth-pulse skill tells Claude to treat the audience list as unavailable for export unless a call actually returns it. What growth-pulse does take from Mailchimp is analytics: campaign results, the email-attributed slice of revenue, and subscribers added and lost.